Running a CQL search against Confluence Cloud means using the older v1 REST API, since CQL search is grouped there with the legacy endpoints. Anthropic's confluence-api skill, from the confluence plugin in claude-tag-plugins, places v1 under the path `/rest/api/`. Endpoints for pages and spaces that the skill lists, such as `GET /api/v2/spaces`, belong to the v2 API, whose prefix is `/api/v2/`.